Seeing `relay disconnected, reconnecting` is normal for an MCP tunnel client in Claude Enterprise. The log uses `relay` for Anthropic's tunnel endpoints, and Anthropic can close a connection at any time, such as during its own deployments. The tunnel client reconnects without help, while new requests use another open connection. Troubleshoot it as a tunnel client that never connects, starting with the `doctor` command, only if `attempt` keeps rising, all connections stay down for more than 1 minute, or a pod stops being Ready.